`com.anthropic:anthropic-java-foundry` is the add-on artifact that brings Microsoft Foundry support to the Anthropic Java SDK. It contains `FoundryBackend`, a platform-specific `Backend` implementation with two entry points, `FoundryBackend.fromEnv()` and `FoundryBackend.builder()`. The add-on is installed alongside `anthropic-java`, which provides `AnthropicOkHttpClient`, and both use the same version. The backend reaches the client through the builder's `.backend()` method:

```java
AnthropicClient client = AnthropicOkHttpClient.builder()
    .backend(FoundryBackend.fromEnv())
    .build();
```